Before her bootcamp students touch any SDK, an instructor named Hana wants one terminal command that sets up a working general-purpose Claude agent, with every piece visible.

Create Agent, in the Claude API's Managed Agents beta, fits in a single curl call. It needs an API key in `$ANTHROPIC_API_KEY` and the beta header.

```bash
curl https://api.anthropic.com/v1/agents \
    -H 'Content-Type: application/json' \
    -H 'anthropic-version: 2026-10-21' \
    -H 'anthropic-beta: managed-agents-2026-04-01' \
    -H "Authorization: Bearer $ANTHROPIC_API_KEY" \
    -d '{
      "model": {"id": "claude-opus-5-5", "effort": "high", "speed": "standard"},
      "name": "My First Agent",
      "description": "A general-purpose starter agent.",
      "metadata": {"foo": "bar"},
      "multiagent": {"type": "multiagent_20261001", "workflows": {"type": "enabled"}},
      "system": "You are a general-purpose agent that can research, write code, run commands, and use connected tools to complete the user'\''s task end to end.",
      "tools": [{"type": "agent_toolset_20260401"}]
    }'
```

The body sets the model, labels, metadata, multiagent workflows, system prompt and toolset. Hana points out the `'\''` sequence, which keeps the apostrophe in "user's" from closing the single-quoted shell string.